A developer at a small tutoring company is building a Windows desktop app on the Zoom Video SDK. She wants the actual pixels of each participant's camera picture so that her own code can work on them, and she would like a complete example to start from.

The partner-built Zoom plugin in Anthropic's knowledge-work-plugins GitHub repository includes one. Its Windows Video SDK example "Raw Video Capture" gives C++ code for capturing raw YUV420 video frames for custom processing. YUV420 is a pixel format that stores brightness and color in separate planes. The file is at `partner-built/zoom-plugin/skills/video-sdk/windows/examples/raw-video-capture.md`. It contains a `RawVideoCapture` class, split into `RawVideoCapture.h` and `RawVideoCapture.cpp`, that writes frames to a file. It also has a `MyDelegate` class that starts and stops capture for each user.